An on-call engineer, Rashid, gets an alert that a nightly job checking a skill's version has failed. The log says only "400". His script records the HTTP status and throws away the response body, so he cannot tell one failure from another.

The job calls Get Skill Version, `GET /v1/skills/{skill_id}/versions/{version}`, in the Claude API's beta Skills API. This endpoint has two specific error codes, and they share HTTP status 400:

- `claude_code_key_creator_not_member`
- `organization_on_hold`

Because the status is the same, the body is what separates them. The code is the value of `error.details.error_code` in the response body, so Rashid should parse the body and log that field next to the status. His handler also needs a fallback path, since any method of the Claude API can return the general HTTP errors as well.